# The network side of a Claude Enterprise MCP tunnel

Several conditions for an MCP tunnel install on Kubernetes concern the network around the cluster, and they are settled before the stack is deployed.

**Outbound traffic.** The firewall has to permit DNS, along with outbound connections on TCP 443 to the required hostnames.

**The organization's IP allowlist.** If the Claude Enterprise organization has one, it must include the egress address of the deployment, or that of the forward proxy which the deployment uses. An Owner adds the address, so the engineer has to find it out and pass it on.

**Forward proxies.** On a network with a forward proxy, setting up that proxy comes ahead of the tunnel install. There are two exceptions. The step is skipped when it was already completed for this install, and when a host is being added by copying the first host's files. Images built for a forward proxy are tied to a release: if they were built on one release and the engineer is now verifying another, they must be built again on the one being verified.

**Access to `api.anthropic.com`.** Network policy can decide the certificate option as well. The stack's own proxy, `mcp-proxy`, needs a server certificate from a certificate authority (CA) that the tunnel trusts. Where the deployment can't reach `api.anthropic.com`, or can't be given a setup token, **Your own CA** is the option designed for the case. The engineer creates the CA, and the cost is that its key sits in the deployment. If the key must stay out, **Your own server certificate** is the choice.

**The servers at the far end.** Each MCP server must use the Streamable HTTP transport, require OAuth, and fit the limits for MCP servers.